Ingrid maintains a script that hands style rules to Claude Code's helper agents. One helper gets resumed many times in a long migration, and she has begun writing marker files so that the rules aren't pasted in again on every resume.

She can delete that bookkeeping. Her script is a `SubagentStart` hook that returns `additionalContext`, the string added to a subagent's context:

```json
{
  "hookSpecificOutput": {
    "hookEventName": "SubagentStart",
    "additionalContext": "Use the team's naming conventions for new files"
  }
}
```

When the hook runs again for the same subagent, Claude Code injects the returned text only if the subagent's context doesn't already hold the copy from an earlier run. Once auto-compaction discards that copy, Claude Code injects the context from the next run again. Ingrid's hook should return the rules on every run, because marker files that suppress them would also prevent that re-injection after compaction.